**Q: I put `CLAUDE_CODE_DISABLE_POWERSHELL_CMD_RM_DENY=1` in the `env` block of my Claude Code settings file, but `cmd /c rd` on a top-level folder is still denied. What did I miss?**

The location. Claude Code ignores this variable in a settings file's `env` block, so it has to be set in the environment that launches Claude Code. In Windows PowerShell:

```powershell
$env:CLAUDE_CODE_DISABLE_POWERSHELL_CMD_RM_DENY = "1"
claude
```

That turns off the PowerShell tool's check (v2.1.283 or later) that denies `rd`, `rmdir`, `del`, and `erase` run through `cmd` against system paths: the filesystem root, drive roots, their top-level directories, and your home directory. It doesn't loosen `Remove-Item`, which stays denied on a system path whether the variable is set or not.